**Decision Guide: Which Output to Request from the instrument-data-to-allotrope Skill**

Scientists use the instrument-data-to-allotrope skill, part of the bio-research plugin in Anthropic's anthropics/knowledge-work-plugins repository, to standardize instrument data for laboratory information management systems (LIMS), data lakes or downstream analysis. The destination of the data determines the right output.

**Is the data going to a LIMS that expects the Allotrope Simple Model (ASM), a data lake or long-term archival?** Choose ASM JSON, which is the default. It keeps the full semantic structure, includes ontology URIs and validates against Allotrope schemas.

**Will someone open it in Excel, run a quick analysis or load it into a system without JSON support?** Choose flattened CSV. This is a 2D table with one row per measurement and the metadata repeated on each row.

**Are both kinds of use expected?** The skill can generate both formats, an option it describes as giving maximum flexibility.

**Is the goal a production pipeline?** Generating parser code for production pipelines is one of the skill's common triggers, alongside converting instrument files, standardizing lab data and preparing uploads to a LIMS or electronic lab notebook (ELN).

**Does the organization have its own schemas or formats?** The skill names three ways to customize it:

| Need | Change |
|---|---|
| Company-specific schemas or ontology mappings | Modify the `references/` files |
| Schemas defined in a LIMS, data catalog or schema registry | Connect to that system through an MCP (Model Context Protocol) server |
| Proprietary instrument formats or internal data standards | Extend the `scripts/` |